Missing transcription outputs after Zoom Scribe has accepted a batch job call for three checks: cloud storage permissions, the summary at `/jobs/{jobId}`, and `/jobs/{jobId}/files`. The likely explanations are expired STS credentials, a mismatch in the S3 URI or its auth, a mismatch in the output layout or URI, and, for apps that depend on callbacks, a webhook endpoint that cannot be reached. The entry "Batch job accepted but outputs never appear" in the partner-built Zoom plugin's Scribe troubleshooting guide (anthropics/knowledge-work-plugins) covers this case.